Anthropic's guidance on indirect prompt injection is what a non-promptable Claude offering follows to defend against hidden instructions. These are directions carried inside material that Claude receives, and files, transcripts, and web pages can all contain them. A non-promptable offering depends on limits that its product enforces, and following this guidance is part of the "Protect against hidden instructions" guardrail, one of the two that limit which instructions reach Claude.